Teachers at a school report that the worksheets and small pages Claude builds for them sit blank for a while before anything appears. The school's network administrator recently blocked Google's font servers, with a rule that discards the packets without answering.

The way the block behaves matters. An artifact in Claude Desktop or claude.ai that uses a Google Fonts typeface requests `fonts.googleapis.com` and `fonts.gstatic.com`. A silent drop leaves that request waiting, which delays the page's first render. Blocking the two hosts is a legitimate choice, since both are optional and artifacts switch to fallback typefaces without them. The administrator should change the rule from a silent drop to a fast rejection, so the font request fails immediately and the artifact can draw itself in a fallback typeface without the wait.